A vice president at a medical supplies distributor spent Monday mornings rearranging numbers into the layout her executives liked, which left little time to explain why deals had moved. Travis Bryant, Head of US Mid-Market GTM at Anthropic, avoids this by encoding the required layout into a scheduled Claude Cowork skill. The weekly forecast report it builds follows the exact format Anthropic's sales leadership wants to read: top-line metrics, top deals, movers and decliners, and the forecast snapshot rolled up from each first-line manager. The skill deploys the single-page web report to an internally shared link before Monday's forecast call. Bryant's remaining Monday job is to add commentary, a division of labor he sums up as "Claude builds the what; I do the why."